`client.beta.organization.service_accounts`, `client.beta.organization.federation.issuers` and `client.beta.organization.federation.rules` are three Claude Admin API accessors in the Python SDK (releases from August 26, 2026 on) with an identical method set: `create`, `list` and `archive`. The first handles the organization's service accounts, and the other two handle workload identity federation. None of the three works with an API key. The SDK client, `client` below, must authenticate with an `org:admin` OAuth bearer token.

```python
client.beta.organization.service_accounts.list()
client.beta.organization.federation.issuers.list()
client.beta.organization.federation.rules.list()
```